A front-end developer's template picker shows raw identifiers like `code_review`, with no friendly label, picture or hint about what to fill in. He is about to keep his own lookup table of labels.

With Model Context Protocol (MCP) prompts, the server can supply those details. An entry in the `prompts` array of a `prompts/list` result can carry `name`, `title`, `description`, `arguments` and `icons`. `name` is the unique identifier, and the other four are optional, so the picker should cope when they are missing. The example in specification version 2026-07-28 has a required `code` argument:

```json
{
  "name": "code_review",
  "title": "Request Code Review",
  "description": "Asks the LLM to analyze code quality and suggest improvements",
  "arguments": [
    { "name": "code", "description": "The code to review", "required": true }
  ],
  "icons": [
    {
      "src": "https://example.com/review-icon.svg",
      "mimeType": "image/svg+xml",
      "sizes": ["any"]
    }
  ]
}
```